**Can I show my product's existing web editor inside my app's UI in Claude, rather than rebuilding it?**

Yes, an MCP App can do this with an embedded site. An embedded site is a website that your MCP App loads in an `<iframe>` inside its view, and a view is one rendered instance of your app's UI in Claude. Your product's own editor or dashboard is a typical thing to show this way.

The feature is meant for developers who already have a working MCP App in Claude, served by a remote MCP server. Adding the `<iframe>` isn't enough: you declare the site's origin, and Claude has to allow that origin for your connector before the site loads.